To keep files short, a developer at a craft-beer distributor plans to list only the settings she cares about in each Slack channel's Terraform block, assuming everything else stays untouched.

Claude Tag resources in Anthropic's Terraform provider don't work as partial updates. Each one declares the complete settings of one Slack channel or workspace. Terraform clears a setting that is left out, and an inherited value then applies, such as the workspace's value in a channel. This block therefore clears any stored `instructions`:

```hcl
resource "anthropic_beta_claude_tag_slack_channel" "deliveries" {
  slack = {
    workspace_id = "T01ABCD2EFG"
    channel_id   = "C0123456789"
  }

  settings = {
    enabled = true
  }
}
```

One exception exists: a channel's reply mode is not cleared when omitted. She should write out every other setting that she wants kept. The Claude Tag API behind these resources is in beta, for Claude Enterprise organizations only.